**Destroy exceptions for two per-workspace Anthropic resources**

`anthropic_workspace_service_account` and `anthropic_federation_rule_workspace`, both from the Anthropic Terraform provider, each have a normal `terraform destroy` result and one exception.

- `anthropic_workspace_service_account`: destroy takes the service account out of the workspace. In the organization's default workspace, it only returns the account's role to `workspace_user`.
- `anthropic_federation_rule_workspace`: destroy disables the federation rule in that workspace. If the rule has `applies_to_all_workspaces` set to `true`, it remains enabled there.